A developer named Ingrid is building a translation tool for an AI chat application. She sketches a feature that scans everything the user has typed so far and peeks at what a neighboring notes tool returned, hoping to guess the right tone.

The Model Context Protocol (MCP), version `2026-07-28`, is designed against that. One of its principles says servers should not be able to read the whole conversation or "see into" other servers. Ingrid's translation server receives only the contextual information it needs, while the full conversation history stays with the host, the application that runs the clients. Each server remains isolated. Any interaction across servers, such as between notes and translation, is controlled by the host, and the host process enforces the security boundaries. She should design the tool around the context it is given.